**`ANTHROPIC_FOUNDRY_AUTH_TOKEN` and `ANTHROPIC_FOUNDRY_API_KEY` in Claude Code**

`ANTHROPIC_FOUNDRY_AUTH_TOKEN` holds a bearer token, such as a Microsoft Entra access token, for authenticating Claude Code to Microsoft Foundry. Claude Code sends it as the `Authorization: Bearer` header. `ANTHROPIC_FOUNDRY_API_KEY` holds an API key for Microsoft Foundry authentication instead. The token takes precedence over the API key, and it also takes precedence over the Azure default credential chain. The token below is a placeholder.

```bash
export ANTHROPIC_FOUNDRY_AUTH_TOKEN="your-entra-access-token"
```